**`model_id_overrides` on Microsoft Foundry**

`inference.model_id_overrides` maps a Claude API model ID to a deployment name when a self-hosted Claude Managed Agents server uses Microsoft Foundry. Each Foundry request names a deployment, and the server sends the model ID as that name. Add a mapping if your deployment is called something else.

```yaml
inference:
  provider: foundry
  foundry:
    resource: my-resource
  model_id_overrides:
    claude-opus-5-6: team-a-opus
```